Finding which machines to lock out precedes every other workflow step in Claude for Manufacturing's morning production report. The check uses a script from the `morning-plant-pulse` skill:

```
python3 -I <this skill's folder>/../morning-plant-pulse/scripts/pulse_compute.py \
  --exports <export folder> --safety-only [--profile <profile_path>] [--diagnoses <folder of diagnosis records>]
```

If the pulse has already run the script, as in the overnight Chain 3, Claude does not run it again. A report for a site that is not the profile's default omits `--profile`, and `--out` is forbidden outside Chain 3. The check is required on each run of the `daily-production-report` skill.